Step 0 of binder-gauntlet, target preparation, is a CPU step in the miniprotein binder workflow of Anthropic's `life-sciences` repository. Its inputs are the target FASTA, the public structures and the alignment if the user built one. Claude Code trims the construct, picks the site and writes `target/README.md`, which lists the residues chosen and why. The output is the `target/` folder. On a cluster, `target/` and `TOOLS.md` are then copied onto the work volume.